After swapping in a different release of Zoom's Windows library, a product engineer wonders whether the list of callbacks he implemented earlier is still complete, or whether an example written for another release can be trusted.

The Zoom plugin's build-errors guide, in Anthropic's knowledge-work-plugins repository, warns that Zoom Windows SDK versions may have different required methods, and says to always check the headers of the specific SDK version in use. Required methods are the pure virtual ones, marked `= 0` in the interface. A quick way to list them for the meeting service header is:

```bash
# Search for pure virtual methods in interface
grep "= 0" SDK/x64/h/meeting_service_interface.h
```

He can then compare the methods of the interface he derives from, such as `IMeetingServiceEvent`, with his class. Any one left unimplemented produces a "cannot instantiate abstract class" error.